"Why is my limit different from my teammate's?" is a question that a Claude Enterprise admin can answer from the Spend Limits API. Call `GET /v1/organizations/spend_limits/effective` and compare the two members' rows. One might show `rbac_group` while the other shows `user`, meaning an override was set for that person; `seat_tier` and `organization` are the other known levels. The field that holds this value is `source`. Any tool that reads it should pass over unfamiliar values without raising an error, because the set of scope types is open.